`tfcompat`, the breaking-change tool in anthropics/terraform-provider-anthropic, runs both the old and the new provider through four stages:

- `validate`: configurations and a reference to every path.
- `fresh`: plans from no state.
- `live`: plans over existing state, both unchanged and edited.
- `destroy`.

After the stages comes a narrowing step, in which a workspace that changes several values is split until the finding covers one value.